**Legal's part in a launch's security review**

Lawyers reviewing a launch do not decide security questions by themselves. They bring in the security team, confirm that its review took place, and make sure whatever it found is dealt with. The trigger is new attack surface, which can mean added endpoints, stored data at rest, access paths or authentication requirements. Changes confined to the interface, with no backend work, skip this step, although one labeled "UI change" that introduces a new API call is not confined to the interface. Anthropic's product-legal plugin sets this out as category 3, security, of its launch review framework.